A contractor for a university lab replays last year's spreadsheet of bots and their team spaces to rebuild access. Most rows go through, but a few come back with HTTP 400 and others are rejected too.

Archived items are a likely cause. The script calls the Claude API's beta Add Workspace To Service Account endpoint, `POST /v1/organizations/service_accounts/{service_account_id}/workspaces`, which refuses them on both sides of the pairing. When the `workspace_id` in the body points to an archived workspace, the endpoint returns 400. When the `service_account_id` in the path belongs to an archived service account, that account cannot be added and the request is rejected.

For each failing row, she should check whether the workspace or the service account has been archived since the spreadsheet was written, and drop those rows from the run.